**An agent that has nothing to do while a render finishes**

Priya builds a video-production agent. One of its tools starts a render that runs for twenty minutes, and once the other steps are done, the agent has no useful move left. Her workaround is a dummy "do nothing" tool that she wrote herself.

The Claude beta Messages API (`POST /v1/messages`) has a tool for this case. The wait tool, `BetaWaitTool20261101`, is what the model calls when it has nothing to do until a running tool call has a result. Priya can drop her dummy tool and add this entry to `tools`:

```json
{"type": "wait_20261101", "name": "wait"}
```

The model calls it by the name `wait`, which also appears in `tool_use` blocks. She should declare it from the conversation's first request. The API does not do the waiting itself, so her code decides when the next request goes out.